**Troubleshooting long conversations with Claude on paid plans**

The symptoms below relate to automatic context management, a feature of paid Claude plans (Pro, Max, Ultra, Team, Enterprise). When a conversation nears the limit of its context window, the number of tokens Claude can take in, Claude summarizes earlier messages to free up room for new content.

**Symptom: Claude appears to be "organizing its thoughts" partway through a long chat.**
Nothing is broken. This is automatic context management doing its job, and you may see it occasionally in long conversations.

**Symptom: you worry that summarized messages are gone.**
They are kept. The full chat history is preserved, and Claude can reference it even after earlier portions have been summarized.

**Symptom: the conversation hit a context window limit.**
First confirm that code execution is enabled, since automatic context management does not work without it. With code execution on, conversations can continue indefinitely in most cases. Rare edge cases can still reach the limit, for example a very large first message or a system error.

**Symptom: your usage limit is being consumed faster than you expected.**
Consider how long the conversation has become. Longer conversations that trigger automatic context management use more of your usage limit.

**Symptom: less context seems available than you want.**
Look at how many tools and connectors are active. These features are token-intensive, so paying attention to the number you keep active helps maximize the context left for the conversation.